**Scoping an upgrade ticket: Claude Opus 5.5 to Claude Opus 5.6**

*My manager wants a risk list before we estimate. What can actually break?*

Eight changes can break code written for Claude Opus 5.5:

1. 30-day data retention is required, except for eligible organizations.
2. Editing earlier turns of a conversation returns an error by default.
3. Structured outputs have a new stop reason for rare schema mismatches.
4. Most nonstandard schema keywords return an error.
5. Computer use on Amazon Bedrock requires the toolset.
6. Some MCP server names return an error.
7. Fast mode requests can return an error.
8. Extended batch output isn't available.

The Claude Opus 5.6 migration guide covers the code updates. Budget time for behavior differences as well, such as effort levels and streamed thinking summaries, since those can affect an application without any API error.